**Seeing every matter and which one is active (claude-for-legal, product-legal plugin)**

A practitioner handling several client engagements, called matters, may want one overview of them all. Anthropic's product-legal plugin provides it as a six-column table: Slug, Client, Matter type, Status, Opened and Active. To build it, Claude is instructed to go through each `matters/*/matter.md` file and read the status from the front-matter or opening lines. The matter now in use gets a `*`, and closed matters found in `_archived/*` are grouped apart beneath an "Archived" heading. The matter-workspace skill produces this overview with the command:

```
/product-legal:matter-workspace list
```